**Getting the Claude mobile and Slack apps from Claude Code**

To put the Claude mobile app on a phone, display a download QR code from a Claude Code session; `/mobile` does this, and so do its aliases `/android` and `/ios`. Bringing Claude into Slack uses a different command. Installation of the Claude Slack app involves an OAuth flow finished in a browser, which Claude Code launches when you run `/install-slack-app`.